`/claude-for-msft-365-install:bootstrap` builds a bootstrap endpoint, one of two ways to give each Claude for M365 user or team a credential of its own. Set `bootstrap_url` and `entra_sso=1` in the manifest, and have the endpoint return `gateway_token`, `google_client_secret`, or another credential. Before answering, the endpoint validates the signature, issuer, and audience of the user's Microsoft Entra token, so each user gets only their own values. This approach works with Anthropic's Microsoft Entra application.